# How to prepare a clinic letter for sending

These steps apply to letters produced with the client-letter skill in the legal-clinic plugin of Anthropic's claude-for-legal repository. The skill drafts routine client correspondence for law school clinics, and it describes its output as "a student draft for supervising-attorney review, not a final letter." The reason it gives is that sending the letter has legal consequences for the client and may constitute legal advice or communication on the client's behalf.

**First, read it as the client would.** The skill instructs Claude to explain any legal term the client might not know the first time it appears. Its model sentence is: "We filed your 'answer' — that's the document that tells the court your side of the story."

**Then confirm the skill's three pre-send checks.**

1. The draft has been reviewed under the clinic's supervision protocol (queue / flag / lighter-touch), which is set in `~/.claude/plugins/config/claude-for-legal/legal-clinic/CLAUDE.md`.
2. Every internal review label is gone from the client-facing copy. That covers `[AI-ASSISTED DRAFT]` and any `[VERIFY]` or `[FACT NEEDED]` tags.
3. The sign-off conforms to your jurisdiction's student practice rule for correspondence signed by a law student.

For the second check, look above the letter. On the brief status update template, the skill puts `[AI-ASSISTED DRAFT — requires review per plugin config supervision step]` there as a note meant for you, the student. The client is never its audience, so strip it before the letter goes out.

**Last, wait for approval.** A licensed supervising attorney reviews the letter, edits it and signs off before it leaves the clinic. Do not send it without supervisor approval.